**Troubleshooting: every model call fails behind your proxy in self-hosted Claude Managed Agents**

*Symptom.* You placed a proxy or gateway of your own between a self-hosted Claude Managed Agents server and the service that answers its model calls, and now all model calls fail.

*A cause to check.* The proxy may be refusing `metadata.user_id`, a field in the request body. On calls that carry this field, your proxy or gateway has to accept it, and a rejection makes every model call fail.

*Is the field being sent?* That depends on the destination. The server includes it on calls to the Claude API, to Microsoft Foundry, and to a model gateway that accepts Claude API requests as they are. It omits the field for Amazon Bedrock, for Claude Models on Google Cloud (Google managed), and for gateways with a different request format. If your calls are in the second group, this field is not the cause.

*What the field holds.* Unless you change it, the value is the label `cma-server`. All servers use that same label, so it reveals nothing about which deployment, user or session made the call. Anthropic can use it to count self-hosted Managed Agents usage when a call reaches Anthropic, including when a proxy has stripped the `User-Agent` header.

*Fix.* Change the proxy so that it accepts `metadata.user_id`. The setting `inference.metadata.user_id` swaps the label for an identifier that you pick, but the field is still in the body and the proxy still has to accept it.

*Forwarding.* When a gateway or proxy passes a call along to another provider, `metadata.user_id` can travel with it.